Out of habit, Kwabena writes the end of a day as 23:59:59. Reviewing his game studio's token report, a teammate worries that this cuts off the final moments before midnight, since the end of the range is exclusive.

The report comes from `GET /v1/organizations/analytics/usage_report`, the legacy Claude Enterprise endpoint that requires an API key with the `read:analytics` scope. It has a rule for this case: a `starting_at` or `ending_at` in the last second of a minute counts as the start of the next minute. Kwabena's `ending_at=2026-03-01T23:59:59Z` is thus treated as midnight at the start of March 2, and the range runs through all of March 1.

The rule covers start times too, so `starting_at=2026-03-01T08:59:59Z` begins the range at 09:00. Anyone writing a new integration should use `GET /v1/organizations/analytics/usage` instead.